A frozen system prompt is one that stays byte-identical across Claude API requests, with no interpolated date, mode or user name. Such values would sit at the front of the prefix and invalidate all cached content downstream. Dynamic context goes later in `messages`:

```json
"system": [{"type": "text", "text": "<stable core>", "cache_control": {"type": "ephemeral"}}],
"messages": [
  ...history,
  {"role": "user", "content": "..."},
  {"role": "system", "content": "Mode: review"}
]
```

Where mid-conversation system messages are unsupported, text in a user message serves instead. A message added at turn 5 invalidates nothing before turn 5.